Adoption numbers in Claude Enterprise analytics, such as active members by group, chats per active member, and connector use, are diagnostics that tell an admin where to look. None of them is a target to manage. Once an organization turns one of these diagnostics into a quota, members optimize for the number instead of the work.